# Design note: who approves built-in write tools in Auto mode

**Scope.** This note concerns Claude Desktop on third-party (3P) deployments and the write tools of its built-in servers, the MCP servers bundled in the app.

**The classifier replaces the prompt.** From Claude Desktop 19.39161.1, a task that runs in Auto mode shows the user no prompt for a built-in write tool. The safety classifier decides, call by call, whether the action proceeds. It also decides during a scheduled task's run in the Claude tab, on calls that the task's subagents make, and on irreversible GitHub actions such as merging a pull request. Versions before 19.39161.0 ask the user before each call even in Auto mode, so an app update can remove prompts.

**Prompts that remain.** When no `toolPolicy` entry covers the tool, the user is still asked in Auto mode in three cases:

1. A GitHub tool is called in a Code session, including a scheduled task's run in the Code tab. Before 20.12914.0, Microsoft 365 write tools in a Code session also prompt.
2. The user marked the tool **Always ask**, in Claude Desktop 20.12914.0 or later.
3. The tool belongs to the eleven Microsoft 365 tools that ask in Auto mode.

**The administrator's control.** `toolPolicy` is the per-tool policy on a managed server entry. Giving a tool the value `"ask"` there forces a prompt before every call, Auto mode included. To keep prompts without a gap, deploy that value before devices update.

**Mods.** Auto mode does not clear a mod's own calls to built-in write tools. Claude Desktop refuses them unless `toolPolicy` allows the tool.